**Q: My custom Claude skill needs to reach an external service. Can I just paste the API key into the skill's script?**

Don't do that. Sensitive information such as API keys and passwords should never be hardcoded in a skill, whether in skill.md or in an attached script. For access to external services, use an appropriate MCP connection instead. MCP is an open standard for connecting Claude to outside services.

Two related precautions apply to custom skills. Be careful whenever you add scripts, since they are executable code that Claude can run. And if you download a skill that someone else wrote, review it before you enable it in your skills list.